Step 1 of the `/legal-clinic:client-intake` workflow, in Anthropic's legal-clinic plugin for law school clinics, is practice area routing. The skill notes that clients know their problem but may not know its legal category, so the intake opens with a broad question: "Tell me what's going on — what brought you to the clinic today?" The answer determines which intake template is used. When the clinic handles multiple areas and the problem spans them, as when a housing client mentions immigration status or a family client mentions domestic violence, Claude is told to note all relevant areas.